The developer of a recipe app wrote all her test questions herself, in tidy full sentences about classic dishes. Her users send fragments like "leftover rice no eggs??" She wonders whether her scores for the app's Claude API assistant say anything about launch day.

Anthropic's eval health checklist covers this as realistic distribution: the cases in an eval, meaning the scored test set, should resemble production traffic. The check is small. She takes a handful of her cases and compares them with messages that real users sent.

Where the two obviously diverge, she names the difference up front when presenting results, for example: "These cases are complete sentences, while live requests are mostly fragments." Readers of the scores can then calibrate how far the results transfer to production.